FullEnrich's Waterfall Enrichment, which queries third-party contact-data providers in sequence, is governed by FullEnrich's Data Processing Agreement (DPA). The company's Claude marketplace listing says that FullEnrich processes these lookups on the customer's instructions under the DPA, and that the customer determines the purpose and the appropriate legal basis. CCPA commitments for this service are set out in section 3 of the DPA, which is linked at https://fullenrich.com/data-processing-agreement.